**Server-side refusal fallbacks: what they do and when to include them**

Server-side refusal fallbacks are a beta feature of the Claude Messages API. When Claude Fable 5.2 declines on policy grounds, the API runs the identical request again on a fallback model within the same call. Anthropic recommends including `fallbacks` and its beta header by default for `claude-fable-5-2`. Leave them out on the Batches API, which rejects the parameter, and on Amazon Bedrock, Vertex AI and Microsoft Foundry, where it is unavailable.

```bash
curl https://api.anthropic.com/v1/messages \
  -H "Content-Type: application/json" \
  -H "x-api-key: $ANTHROPIC_API_KEY" \
  -H "anthropic-version: 2026-10-21" \
  -H "anthropic-beta: server-side-fallback-2026-07-01" \
  -d '{
    "model": "claude-fable-5-2",
    "max_tokens": 16000,
    "fallbacks": [{"model": "claude-opus-4-8"}],
    "messages": [{"role": "user", "content": "Hello"}]
  }'
```